**Which headers does List Session Threads accept?**

*I'm writing my own HTTP wrapper for Claude Managed Agents. Apart from authentication, which headers go on the call that lists a session's threads?*

List Session Threads (`GET /v1/sessions/{session_id}/threads`, in beta on the Claude API) accepts three headers, all marked optional:

- `anthropic-version`, a string
- `anthropic-beta`, an array of `AnthropicBeta` values
- `anthropic-workspace-id`, a string

Anthropic's example requests for the Claude API, Claude Platform on AWS and Google Cloud (Anthropic managed) all send the first two with these values:

```
anthropic-version: 2026-10-21
anthropic-beta: managed-agents-2026-04-01
```

Those are good values for your wrapper to follow. Of the three examples, only the one for Claude Platform on AWS sends `anthropic-workspace-id`.